**I heard Claude's Small Business plugin runs payroll for you automatically. True?**

Not quite: you are the one who submits the run. The `/plan-payroll` skill in the Small Business plugin does the preparation. It checks that you'll have the cash for payroll, drafts reminders for overdue invoices and gets the payroll run ready for you to submit. To do this it runs three of the plugin's other skills in sequence, `cash-flow-snapshot`, `invoice-chase` and `payroll-prep`, and asks for your decision between steps. The invoice reminders are drafts as well, which Claude shows you before anything sends. Start it by typing `/` in the chat bar and picking `/plan-payroll`.